The system prompt is the place to guide how a Claude Managed Agents (beta) agent uses multiagent orchestration: it should state when to use a workflow run, the background execution of a program that runs many agents. Guidance matters because timing is the agent's call. The developer controls availability, choosing whether the agent may use subagents, dynamic workflows or an advisor model, and can also restrict it to a list of named agents. The agent then determines when to reach for what it has been given.